Ultrareview in Claude Code, the cloud review launched with `/code-review ultra`, typically costs $5 to $25 per review once any free runs are used up. The size of the change under review determines where in that range a given run lands. Before the review starts, the launch dialog displays an estimate, and the cost matches that estimate. Because ultrareview is a research preview, the pricing is subject to change.